A paralegal at a small litigation firm dislikes memorizing command names. He would rather ask in ordinary words whether someone has already built a tool for tracking deadlines. The registry-browser skill of the Legal Builder Hub plugin, part of Anthropic's claude-for-legal repository, is written for requests like his. Its description says to use it when the user says "browse", "search skills", "find a skill for" or "what's out there for".

A request that begins "find a skill for" and names his task therefore fits the skill's intended use. The same skill also covers a second situation: a user who wants to add a new registry, a collection of community legal skills, to the watchlist of registries that the plugin searches.